**Q: My loop assumes a `wait` call always follows a running result. Today, with a build still going, Claude asked for a different tool. How should a Claude Messages API agent handle that?**

Treat it as an expected branch of async tools. After a `tool_result` with `status: "running"`, Claude calls other tools instead of `wait` when it has other work. The wait tool is only for moments when it has nothing else to do or say until a result arrives.

Answer those other calls as usual, without holding them for the build. Once the build finishes, its result goes in the next message that you send, as a `tool_result` block with the build call's `tool_use_id`. Your loop therefore needs to check for finished jobs each time it prepares a message.